**Finding overbooked days, focus time and meetings that need prep**

A calendar can look 65% booked and be closer to 85% full once preparation time is counted. Spotting a gap like that means comparing meetings with the emails and documents around them. The same comparison reveals which meetings involve decisions or require prep, where uninterrupted focus time remains, and what scheduling problems to resolve. Claude can do this analysis by searching a user's connected tools at the same time, and for Outlook and the other Microsoft tools it does so through the Microsoft 365 connector.